**Porting a WIF inventory script from Python to Go and Java. In Python a plain loop got every issuer. What's the equivalent?**

Each Anthropic SDK has a construct that fetches further pages of Workload Identity Federation (WIF) list results on demand, for service accounts, issuers and rules alike. In Python it is the ordinary `for` loop:

```python
for issuer in client.organization.federation.issuers.list(limit=20):
    print(f"{issuer.id}: {issuer.name}")
```

Go uses `ListAutoPaging()` and Java uses `autoPager()`. For the remaining languages, TypeScript has `for await`, C# has `Paginate()`, PHP has `pagingEachItem()`, Ruby has `auto_paging_each`, and Rust has `auto_pager()`. The `ant` CLI fetches further pages as well. Here `limit` is the page size, and `client` is an `anthropic.Anthropic()` instance using an `org:admin` OAuth token.